**After an administrator allows SSH hosts**

Once a device has the configuration that allows SSH hosts, the user's first action is to quit and reopen Claude Desktop. A new host is added by entering an address, a port and an identity file, and a host that is already offered can simply be picked. Both happen in the environment picker in Code. The result is an SSH remote session, in which Claude Code runs on the chosen machine and Claude Desktop shows the session. These steps apply to Claude Desktop on third-party (3P), where the feature requires 1.40609.0 or later.